**Why an Enterprise user might not have seen the design beta**

An Enterprise customer on June 17, 2026 needed an admin to switch on Anthropic's design product, because that plan had it off by default. Subscribers to four other paid plans, namely Pro, Max, Ultra and Team, had it enabled by default. These were the availability terms Anthropic gave on that date for Claude Design, which it offered in beta on paid plans.